An office manager at a plumbing supplier gets a system alert to restock a part, yet nobody has bought one in a month. She wonders whether to obey the alert.

According to the inventory-planner skill in Anthropic's small-business plugin, zero sales in 28 days means stop buying. That holds even when a reorder point, the stored stock level that prompts a new order, says otherwise in an ERP (enterprise resource planning) system such as NetSuite. Such a number may have been set years ago, and following it ties up working capital in stock that does not sell. The skill's bad example sees a reorder point of 24 and 6 on hand, and orders 18. It tells Claude to respond like this instead:

```
Zero units sold in 28 days. The stored reorder point says 24 — that is stale.
Not a reorder. Six units, USD 340 tied up. Worth clearing.
```